A crossword-hint app gets steady traffic all day, and its developer wants evidence, stronger than a green flag refreshed at most daily, that Anthropic can still write to the company's Amazon S3 bucket.

The bucket is customer-owned storage for Enterprise Frontier Safeguards (EFS), which is in beta. The signal to watch is in the bucket itself: while the app sends requests, look for new objects arriving under either of these prefixes.

```
slab/
safeguards-data/slab/
```

If requests are flowing and nothing new appears there, the bucket may have stopped working. One exception: a storage destination selected for the workspace in the last few hours might not have taken effect yet.

The Admin API fields `healthy` (did the latest check pass) and `last_checked_at` (when it ran) shouldn't be the only signal. When a day's check reaches no result, both keep their old values, so `healthy` can stay `true` through a failure.